Countersigning a non-disclosure agreement binds the company, so a non-lawyer is stopped before signature even when the NDA has been triaged GREEN (route to signature). Claude learns the user's Role from the `## Who's using this` heading in the plugin's CLAUDE.md config; if it is Non-lawyer, Claude gives that warning, asks whether an attorney has reviewed the agreement, and moves on only after an explicit yes. The gate is written into nda-review, a skill of the commercial-legal plugin in Anthropic's claude-for-legal GitHub repository.